Suppose a skill in your customized Claude plugin skips a step or doesn't match your format closely enough. There's no need to start over: in the session where you ran the skill, ask Claude to add the fix to the plugin, and Claude revises the skill. The revision lasts only if you save the plugin again. This is plugin editing, and it follows the same pattern as the original customization, namely opening a session with the plugin and describing the change to Claude.